**Briefing: results that Montgomery County Food Bank reported with Claude**

**Organization.** Montgomery County Food Bank is a Claude for Nonprofits customer that supplies food across Montgomery County, Texas, where roughly 120,000 people face food insecurity. Over 12 million meals went out through partner agencies, mobile distributions and pantries in the 12 months before its Claude customer case study, distributed by 46 staff and more than 10,000 unique volunteers. The figures below are those reported in that case study.

**Overtime.** Biweekly overtime for drivers and warehouse associates dropped from 99 hours to 11 after Claude helped analyze routing, shift patterns and delivery requirements. The food bank responded to the analysis by staggering start times, which stopped overtime from falling on the same few drivers.

**Partner food costs.** The first partner agency to buy through the food bank spent 40% less on food. The sourcing team had walked it through Claude in Excel to compare what it paid with the at-cost rates that the food bank gets from retail partners, and the agency moved all of its food buying to the food bank.

**Reporting time.** A monthly reporting spreadsheet that had required a week of work took 30 seconds with Claude Fable and Claude in Excel.

**Benchmarking.** President and CEO Scott Burns downloaded public Form 990 filings, the financial statements that nonprofits publish, from local peers and similarly sized food banks across the country. Claude compared government funding against donor funding, pounds distributed, meals and fundraising efficiency. The work would otherwise have gone to outside consultants, and it gave the board a view beyond year-over-year growth. Burns went on to run the same comparison event by event.